Before a 30-day content brief moves on to asset generation, the small business owner gets a chance to check it against their own instinct and request changes. Claude is instructed to show the brief and put these questions to the owner:

- "Does this match your gut?"
- "Anything to adjust?"
- "Ready to feed this to social-content-engine for asset generation?"

This checkpoint is Step 6, owner approval and iteration, in the content-strategy skill of Anthropic's Small Business plugin, found in the anthropics/knowledge-work-plugins repository on GitHub.